**I'm new to this. If my task tracker's board shows up in Claude and I start clicking around, how much can it actually do in my tracker account?**

It can do what you allowed when you connected the connector to Claude. The board is an interactive connector's app, and the access you granted at connection time is the limit on its actions in the connected service.

Within that access, the app can use its own connector's tools without a prompt, for example when you select something in it, and the change can happen in the service immediately. Check what a button does before you select it, just as you would on the tracker's own site.